**Q: Our IND protocol adopts the ICH GCP definition of an adverse event, so that's the definition our FDA reporting follows. Yes?**

No. The NIH/FDA clinical protocol template in Anthropic's clinical-trial-protocol skill (anthropics/healthcare repository) states that for studies performed under an Investigational New Drug (IND) application, FDA regulations require reporting based on the definition in 21 CFR 312.32(a), regardless of the definition used in the protocol. The template makes this point twice: in 8.3.1 for adverse events (AEs) and in 8.3.2 for serious adverse events (SAEs). It accepts that the ICH Good Clinical Practice (GCP) definition of an AE may be more appropriate for some studies, but that choice does not change the basis for FDA reporting under an IND.